A regional sales director spends much of her day working with Claude, but her team's calls, chat threads and recorded video updates all live in Webex. She would like to ask about that material from the same window where she drafts proposals. The Claude marketplace has a listing for this called Webex for Claude. It offers the Webex Suite MCP, an integration that, according to its listing, gives secure access to a user's Webex meetings, messages and Vidcast content directly inside Claude. Vidcast is the video portion of that content, covering a user's own videos, those shared with them and org-wide ones. She can get it with the "Add to Claude" button on the listing, and then ask things like "What meetings do I have this week?"